# Thinking settings are model-specific: how to check before sending

A `thinking` configuration that works on one Claude model may be rejected by another. Applications that route among several models need both a way to look up support and an awareness of each model's defaults.

## Looking up support

The setting below turns off up-front thinking:

```
thinking: {type: "between_tools"}
```

On October 15, 2026, the Models API gained a field that reports whether a model accepts it. Either endpoint returns the field:

```
GET /v1/models
GET /v1/models/{model_id}
```

Read `capabilities.thinking.types.between_tools` for the model in question, and send the setting only when the model is reported to accept it.

## Knowing the defaults: Claude Haiku 5.5

Claude Haiku 5.5, released October 7, 2026, shows why defaults matter. It uses adaptive thinking unless told otherwise and supports the effort parameter. A request carried over from Claude Haiku 4.5 with manual extended thinking, which sets `budget_tokens`, can return a 400 error. Responses may begin with `thinking` blocks, whose text is left out unless `thinking.display` is `"summarized"`.

## Returning thinking blocks

Multi-turn code needs an extra precaution on Claude Haiku 5.5. When a request sends thinking blocks back after `system`, `tools`, or earlier turns have changed, the result can be a 400 error.

## Nearby controls that also changed

Other ways of steering output do not carry over safely from Claude Haiku 4.5 either. Prefilling the assistant message can return a 400 error on Claude Haiku 5.5, and so can each of the sampling parameters `temperature`, `top_p`, and `top_k`.